Two pieces give Claude the context it needs for one of Anthropic's recurring legal documents. MCP servers link Claude to a Google Drive folder holding earlier assessments, and a Skill records the company's format along with the issues to check each time. Anthropic's legal team adopted this setup for privacy impact assessments (PIAs), which Anthropic describes as tedious to write from scratch even when they followed similar patterns.